A retailer moved its in-house inventory tool server from `https://tools.example.com/mcp` to `https://tools.example.com/v2/mcp` and updated the restocking agent's declaration. Since then, the server sees connections arriving with no token at all.

The agent runs on Claude Managed Agents, where a vault (the credential store) matches each MCP (Model Context Protocol) credential to a server by the credential's `mcp_server_url`. The matching forgives host casing, an explicit default port and a trailing slash. It does not forgive a different path, a different subdomain or a non-default port. The stored credential still names the old path, so nothing matches, and when nothing matches the connection is attempted unauthenticated. That explains the tokenless requests. The retailer needs a vault credential whose `mcp_server_url` has the same path, subdomain and port as the `url` in the agent's `mcp_servers` entry.